**I'm not a developer and honestly JSON scares me a little. I just want a Claude plugin for myself. Do I have to build all those folders by hand?**

You don't. The "Create a plugin with Claude" option is meant for this case: it makes a plugin from a conversation, so you get one for your own use without writing files.

For background, a Claude plugin is a folder that bundles skills, MCP connectors, commands, and agents in any combination. Building one by hand means writing a manifest at `.claude-plugin/plugin.json` and adding component directories such as `skills/` beside it. That manual route is there for anyone who wants to lay out the files directly, but a personal plugin can start from "Create a plugin with Claude" instead.